Identical 1920×1080 match stills succeed in one environment of a football-analysis tool and fail in another. Both mark the image block with `"transformations": {"oversized_image": "error"}`, which makes the Claude API reject an image that it would otherwise resize. The environments differ only in the models they name.

That difference decides the outcome, because rejection depends on the limits of every model named on the Messages request. A standard-tier model would downsize 1920×1080 to 1456×819, so the request gets a 400 `invalid_request_error`. The same still fits within the high-resolution tier. When any named model is on the standard tier, scale the still to at most 1456×819. For teams using the server-side fallback beta, a marked image is never served resized in any mode.